`bucket_width` sets the time bucket, the fixed interval over which usage is aggregated, on `/v1/organizations/usage_report/messages` in Claude Platform's legacy Usage and Cost API. It takes one of three values. `1m` is meant for minute-level analysis, `1h` for daily patterns, and `1d` for weekly or monthly reports. The endpoint is supported for Claude Console organizations.